**How to derive an Ideal Customer Profile with the lead-finder method**

These are the five steps that the lead-finder skill in Anthropic's Small Business plugin follows to produce an Ideal Customer Profile, a description of the customers worth finding more of.

1. **Pull every customer with revenue attached.** QuickBooks supplies customer name, total revenue, first invoice date and average days to pay. HubSpot supplies industry, size, source and deal cycle length. An uploaded CSV supplies whatever columns it has.

2. **Rank by value, not by revenue alone.** A customer worth having pays well, pays on time and stays, so the ranking uses all three:

```
value = total revenue x tenure in years, discounted for slow payment
```

3. **Split the top and bottom quartile,** meaning the highest and lowest quarters of the ranked list.

4. **Find what separates them.** Compare the two groups on every available dimension: industry or trade; company size (employees, locations, revenue band); geography (distance from the owner, urban or rural); how they arrived (referral, search, ads, walk-in); what they bought first; and the season or month they arrived.

5. **State the profile in the owner's language,** in two parts:

```
Best customers look like:
  <industry or trade>, <size band>, <geography>
  usually found via <channel>
  first purchase is typically <product or service>

Worst customers look like:
  <the counter-pattern, when it's clear>
```

The first part covers trade, size band, geography, usual channel and typical first purchase. The second records the counter-pattern, meaning what the weakest customers share, when that pattern is clear.